One tool on Leila's MCP server for a ticketing system is harmless on some calls and risky on others, depending on what it is asked to do. A fixed label on the tool can't capture that, so she has started adding notes to the tool's output as a workaround.

Her problem matches a topic of the MCP Tool Annotations Interest Group. Under its charter of 2026-04-20, the group explores the future of the annotation model, asking whether three kinds of extension are worth adding to the Model Context Protocol: runtime annotations (annotations that change between invocations), tool response annotations, and structural changes to the annotation system. The charter treats these as open questions rather than adopted features, so Leila should not count on them. She can offer her ticketing case to the group, which gathers such use cases from server authors.